**Q: A whole team suddenly lost access to a bunch of shared Claude projects. Is there an audit event for pulling all of a group's project shares at once?**

There is: `group_project_shares_revoked`, available through the Claude Compliance API's `GET /v1/compliance/activities` endpoint. It records that an RBAC (role-based access control) group's project shares in one organization were revoked in bulk. The required `group_id` is the tagged ID of the affected group, and the required `revoked_count` is the number of distinct projects whose share with that group was revoked. When present, the optional `claude_project_ids` array gives the tagged IDs of those projects, which lets you see exactly which ones were involved. Each such activity describes revocations in a single organization, and `actor` shows who performed the revocation.